**Q: I assumed `model` is always just a string. So where would I put settings like speed when creating a managed agent?**

In Create Agent (`POST /v1/agents`, Managed Agents beta of the Claude API), `model` takes two forms. One is a plain model string such as `claude-opus-5-5`. The other is a `model_config` object, which gives additional configuration control and is passed as the value of `model` itself.

The object requires `id`, the model that powers the agent. Three fields are optional: `effort` (how hard Claude works on each inference call), `inference_geo` (the geographic region for inference) and `speed` (`standard` or `fast`).

```json
{
  "name": "Code reviewer",
  "model": {"id": "claude-opus-5-5", "effort": "high", "speed": "standard"}
}
```

Not every model supports `fast`, and invalid combinations are rejected at create time.